`display: "summarized"` is a thinking setting in the Claude API that fills the `thinking` field of each thinking block with a summary instead of the raw thinking. The summary keeps the key ideas. It is written by a different model, and the model that did the thinking never receives it. Token accounting follows the reasoning itself: output tokens count the full thinking, not the summary that the developer sees.